**What a `file:line` hit must pass before it is reported**

A location in the code earns a place in a preserved thinking report after someone has read it and either a diff of two consecutive requests or the Claude API's own response has shown the edit. Until then it is a pattern match. Preserved thinking, on models such as Claude Fable 5.2, keeps earlier `thinking` blocks valid only while the content before them stays unchanged. The cause-grouped list of such candidate locations comes from this command:

```text
python3 shared/preserved-thinking-migration/prefix_diff.py --scan path/to/repo
```